**Guarding against malicious links in MCP form elicitation**

A malicious MCP server might place a harmful link in a form mode elicitation request and hope the user follows it. One defense open to a client is declining to display that address as a clickable hyperlink. Clients can adopt such a pattern because the rule is explicit: URLs are disallowed in form mode and belong only in the `url` field of a URL mode elicitation request. That restriction comes from SEP-1036, the Model Context Protocol proposal created 2025-07-22, which records the accepted design rather than later revisions.